**A Bedrock region is set, but other credentials win**

Olumide is a consultant who works with several clients and keeps many credentials in one terminal. He exports `ANTHROPIC_BEDROCK_REGION=us-east-1` and expects the `ant` CLI, the official Claude Platform command-line tool, to use Amazon Bedrock, yet his requests go somewhere else.

Bedrock settings give way to several others in `ant`. Each of these takes precedence over them:

- `ANTHROPIC_API_KEY`
- an auth token
- a profile named with `--profile`
- Google Cloud settings
- Claude Platform on AWS settings
- Microsoft Foundry settings

He doesn't have to inspect every variable by hand, because one command reports which credentials are in use:

```sh
ant auth status
```

If it shows his Claude Console API key, he unsets `ANTHROPIC_API_KEY`, and with nothing else ranking above it, the Bedrock region takes effect.